# Worked example: invoking /example-command with two arguments

This walkthrough follows one invocation of the sample slash command in example-plugin, a Claude Code plugin in the anthropics/claude-plugins-official repository. The command is defined in `commands/example-command.md`, and its frontmatter (the settings block at the top of the file) includes these lines:

```yaml
argument-hint: <required-arg> [optional-arg]
allowed-tools: [Read, Glob, Grep, Bash]
```

**The user sees a hint.** The value of `argument-hint` is shown to the user as a guide to the command's arguments. Here the angle brackets mark one argument as required, and the square brackets mark a second as optional.

**The user types the command.** The file shows a one-argument form, `/example-command my-argument`, and the two-argument form used here:

```
/example-command arg1 arg2
```

**The body refers to the arguments.** In the Markdown body of the file, the placeholder `$ARGUMENTS` stands for what the user supplied, which in this case is `arg1 arg2`:

```
The user invoked this command with: $ARGUMENTS
```

**Claude follows the instructions.** The body tells Claude to do three things on invocation. It first parses the arguments from the user, then carries out the requested action with the allowed tools, and finally reports the results back.

**Tools are already approved.** Because `allowed-tools` names Read, Glob, Grep and Bash, those four are pre-approved for this command, and pre-approval reduces permission prompts.

An author who wanted a particular model for the command could add the `model` field, which overrides the model with a value such as "haiku", "sonnet" or "opus". The sample command leaves that field out.